# Skill, plugin, and marketplace names in Claude Code usage telemetry

Claude Code's usage telemetry, part of non-essential telemetry in Claude Desktop on third-party (3P), contains the names of skills, slash commands, and plugins. It also contains marketplace names: any marketplace in the device's Claude Code managed settings and, in Code sessions, a marketplace that the user adds or that a project's Claude Code settings list. Plugins that come from `allowedPluginMarketplaces` or from the `org-plugins/` directory are handled differently. For those, Claude Code sends the word `inline` in place of a marketplace name.